Yuki manages Macs for a robotics team. She stored the AWS files for Claude Desktop on 3P in a shared system location outside anyone's home folder, and now the engineers want Code sessions over SSH on their remote Linux machines.

The location matters. The key `inferenceBedrockAwsDir` ("AWS config directory") sets the folder with the AWS config/credentials files, and Code sessions over SSH read those files from the same folder under the user's home folder on the host. If the folder is not inside the home folder on the local computer, the SSH sessions need a launcher.

Yuki has two routes. She can keep the shared location and provide a launcher, or she can move the folder inside the home folder, say to `claude-aws`, so that each engineer keeps a matching `claude-aws` folder under their home folder on the host.